Two colleagues on a plant-care advice app are reviewing a TypeScript change. The author wanted a final branch for "any other failure from the Claude API" and named it after the class used in the team's Python prototype, `APIStatusError`. The reviewer cannot find that name in the TypeScript SDK.

The reviewer is right. Between Anthropic's Python and TypeScript SDKs, `APIStatusError` belongs to Python only, where it covers non-2xx HTTP responses. The base exception class available in both languages is `APIError`, written `anthropic.APIError` in Python and `Anthropic.APIError` in TypeScript. The TypeScript fallback branch should test for that class, after the narrower checks:

```typescript
if (err instanceof Anthropic.APIConnectionError) {
  // network failure
} else if (err instanceof Anthropic.APIError) {
  // any other API error
}
```

The network check goes first because `APIConnectionError` is a subclass of `APIError` in TypeScript.